A knitting-pattern generator has an experimental build and a live one, both on Claude Platform on AWS. Today the only thing keeping the experimental build away from live resources is a comment in a config file.

AWS IAM can enforce the separation, because workspaces are the primary IAM resource for Claude Platform on AWS. With each build in its own workspace, a policy grants or denies access to a specific one by referencing the workspace ARN, which has this form:

```text
arn:aws:aws-external-anthropic:{region}:{account-id}:workspace/{workspace-id}
```

Filled in, it reads:

```text
arn:aws:aws-external-anthropic:us-west-2:123456789012:workspace/wrkspc_01AbCdEf23GhIj
```

The last segment is the same `wrkspc_`-prefixed ID that requests pass in the `anthropic-workspace-id` header, so the developer can copy it from the app's configuration. In the experimental build's IAM policy, he grants access to its own workspace's ARN and denies access to the live one's.